"Final assessment on MCP" is the only quiz in the Claude Academy course "Introduction to Model Context Protocol", which covers the Model Context Protocol (MCP). Claude Academy labels it "Quiz 1 of 1" and lists its length as 5 minutes. In the course sequence, the lesson before it is "Prompts in the client", and the lesson after it is "MCP review".